When a self-hosted Claude Managed Agents server fetches short-lived model gateway tokens with the `oauth_exchange` supplier, you can specify trusted certificate authorities separately for the two endpoints involved. Each list is a PEM file that you reference by path. For the OAuth token endpoint, the key is `inference.credentials.exchange.ca_file`. For the callback that returns the signed assertion, it is `inference.credentials.assertion.auth.ca_file`.

```yaml
inference:
  credentials:
    assertion:
      auth:
        ca_file: /path/to/callback-ca.pem
    exchange:
      ca_file: /path/to/token-ca.pem
```